A front-end developer lets Claude Code in VS Code click through his staging site to test a checkout form. He works in auto mode and was used to approving browser steps. After an update, Claude opens pages and fills in fields without asking.

This is Claude in Chrome, the feature that lets Claude act in the browser. Claude Code 2.1.349 (December 16, 2026) changed it in VS Code so that, when it's enabled by default, it follows the session's permission mode. As a result, auto mode and bypass mode no longer ask before browser actions.

He has Claude in Chrome enabled by default, so his permission mode now decides. Auto mode suits the disposable staging site. Before pointing Claude at a site where clicks have real effects, he reconsiders whether the session should be in auto or bypass mode.